**Q: I've fixed the bug in our `spawn-runner` hook. Will all the stuck sessions recover by themselves now, or do I have to poke each one?**

That depends on the status each one shows in the environment's **Activity** tab. For Claude Code self-hosted environments with on-demand runners, available in public beta on Team and Enterprise plans, a session listed as **Queued** needs nothing from you, because it receives its next spawn request on its own. A session listed as **Failed** is blocked from spawning and needs one of two actions: an Owner selects **Retry** on it, or the session's user sends it a new message.